A Claude Data dashboard's page, queries, editor-saved rows and saved query results can be exported through the Compliance API's Download Code Artifact Content endpoint, and so can a Claude Motion film's code, text, editors' changes and media file list. Only current content is exported, and it may shift with no new version. Earlier versions, dashboard drafts and a film's other variants are absent, while material a film doesn't show may be present. In the ZIP archive for `claude_dashboards` and `claude_motion` Artifacts, this content is in `files/_data.jsonl`.